A developer running a live coding assistant pays extra for quicker answers and has been timing each response with a stopwatch wrapper to guess whether the quicker setting took effect. Timing is noisy, and the Claude Messages API already reports the answer. Fast mode, requested with `speed="fast"`, runs the same model with higher output tokens per second. Every response carries a `usage` object whose `speed` field reads `"fast"` or `"standard"`, showing how the request actually ran. In the Python SDK with Claude Opus 5.5, the value is at `response.usage.speed`:

```python
client = anthropic.Anthropic()

response = client.messages.create(
    model="claude-opus-5-5",
    max_tokens=1024,
    speed="fast",
    messages=[{"role": "user", "content": "Hello"}],
)

print(response.usage.speed)  # "fast" or "standard"
```

Logging that field beside each request replaces the stopwatch guesswork.